**Finding the cited result in a multi-turn request**

Consider a Claude Messages API conversation whose first user message carries one pre-fetched `search_result` block, and whose later tool result returns a second. A citation needs an unambiguous way to point at either one. The numbering covers the entire request: it starts at 0, follows the order in which the blocks appear, and does not restart for each message or tool result. Here the pre-fetched block is 0 and the tool's block is 1. Each `search_result_location` citation reports this integer position as `search_result_index`.